Sessions on Lucía's build servers keep getting stopped before any reply appears. As the only DevOps engineer at a small analytics firm, she figures that the company proxy is just slow and plans to give everything a much longer time limit.

Her servers are runners in a Claude Code self-hosted environment, which runs cloud sessions inside her network and is in public beta on Team and Enterprise plans. When a proxy blocks a session's event stream, the long-lived response that carries messages from Anthropic, raising the runner's timeouts doesn't help. She would only wait longer before the runner stops the session.

The change belongs on the proxy. It must pass `GET https://api.anthropic.com/v1/code/sessions/<session-id>/worker/events/stream` through unbuffered and let the response stay open for up to an hour. After that, Lucía should start a new session and check that Claude answers.